**Specification: reasoning rules for a Java model router**

*Scope.* This router sends each turn of a Claude API conversation to a model. It concerns thinking blocks, which carry a model's reasoning between turns.

*R1. Eligibility.* The router offers `claude-mythos-5-2` only in deployments for organizations verified through Anthropic's verification programs, such as the Cyber Verification Program. Other deployments lose no capability by using Claude Fable 5.2, because Claude Mythos 5.2 has the same capabilities.

*R2. Inbound switches.* A conversation entering Claude Fable 5.2 or Claude Mythos 5.2 retains its reasoning when it comes from the other model of the pair or from most models. The router marks arrivals from Claude Sonnet 5.6 and Claude Opus 5.6 as lossy, since the API drops the reasoning on those switches.

*R3. Outbound switches.* Outside the pair, only Claude Opus 5.6 keeps reasoning produced by Claude Fable 5.2 or Claude Mythos 5.2. Every other destination is lossy for the turns that run on it. A retry on one of Claude Fable 5.2's permitted fallback targets counts as such a turn.

*R4. Payload.* The router always sends the whole conversation, both when leaving Claude Fable 5.2 and when returning to it. It does not filter thinking blocks by model. The API discards the ones that the target can't read, doesn't bill for them, and completes the request successfully.

*R5. Observability.* Because a successful response does not show that reasoning survived, the router sends the `thinking-binding-controls-2026-08-01` beta header. The response then reports each dropped block in the top-level `input_transformations` array. Java and PHP name it `inputTransformations`, while C# and Go name it `InputTransformations`.